**I added `run_tools_eagerly=True` to the SDK tool runner for my computer use agent. Anything else needed?**

Yes, streaming. Early start, which lets a browser or computer toolset call begin before Claude's response finishes, is turned on by passing two settings to the tool runner together:

- Python: `stream=True` and `run_tools_eagerly=True`
- TypeScript: `stream: true` and `runToolsEagerly: true`

Update your loop body too. Once `stream` is set, every iteration over the runner hands you a stream where you used to get a message.

Both toolset classes are in beta. Keep in mind that an action started early can't be undone: if the response is later cut off or your loop stops, the action still takes place and its result never reaches Claude.